`sources` on a channel names the level that each stored value comes from in the Claude Tag API (beta, Claude Enterprise only), which manages Claude's settings in Slack. Instructions stored on the channel itself appear under `sources.instructions` as a list:

```json
[
  {
    "type": "slack_channel",
    "slack_channel_id": "slch_011CZkZmRt4vNq8sHbYw2KdX"
  }
]
```

On a workspace object, the matching entry has `type` set to `slack_workspace` and a `slack_workspace_id` such as `slws_011CZkZnWa7xPc3uJfZe5LgT`.